**Troubleshooting: a Claude Admin API key is rejected on some endpoints**

**Symptom.** A script that administers an Anthropic organization through the Admin API works with an Admin API key (`sk-ant-admin...`) for most calls. It can run `client.beta.organization.retrieve()` in the Python SDK, which calls `GET /v1/organizations/me`, and it can list API keys. Requests for service accounts or federation resources are rejected.

**Cause.** Three resources are OAuth-only. Service accounts, federation issuers and federation rules need an `org:admin` bearer token, and an API key is refused. The federation resources belong to workload identity federation (WIF).

| Resource | REST path | Python accessor | API key accepted |
| --- | --- | --- | --- |
| API keys | `/v1/organizations/api_keys` | `client.beta.organization.api_keys` | Yes |
| Service accounts | `/v1/organizations/service_accounts` | `client.beta.organization.service_accounts` | No |
| Federation issuers | `/v1/organizations/federation_issuers` | `client.beta.organization.federation.issuers` | No |
| Federation rules | `/v1/organizations/federation_rules` | `client.beta.organization.federation.rules` | No |

The three OAuth-only resources each offer `create`, `list` and `archive`, while `api_keys` offers `list` and `update`.

**Fix.** Put an `org:admin` OAuth token in `ANTHROPIC_AUTH_TOKEN`, which the default client and the `ant` CLI send as `authorization: Bearer`. Also clear `ANTHROPIC_API_KEY`, because the SDK and CLI choose the API key when both variables are set.

**Verify.** First confirm that the credential reaches the organization, then try an OAuth-only list:

```bash
ant beta:organization retrieve
ant beta:organization:service-accounts list
```

These OAuth tokens are short-lived. A later 401 calls for exporting a fresh token.